**Footnotes to the example Schedule of Activities**

The example Schedule of Activities, a table of procedures by visit in the NIH/FDA clinical trial protocol template, carries two footnotes. Footnote a says serum chemistry includes albumin, alkaline phosphatase, total bilirubin, bicarbonate, BUN, calcium, chloride, creatinine, glucose, LDH, phosphorus, potassium, total protein, AST, ALT and sodium. Footnote b specifies that the pregnancy test is a serum pregnancy test for women of childbearing potential. The schedule is an example to be modified as appropriate, and the template ships with the clinical-trial-protocol skill in Anthropic's healthcare GitHub repository.